**A teammate and I are comparing logs from two organizations. The Claude API's browser-blocking 401 has a different tail in each. Does the wording matter?**

It narrows down which setting is responsible. Both messages start with `CORS requests are not allowed for this Organization`, meaning an organization or workspace setting rejects requests sent directly from a browser. The ending differs:

- `because of custom retention settings` shows up only for data retention arrangements, such as zero data retention (ZDR).
- `because of its settings` covers every other setting that blocks browser requests.

The remedy is identical in both cases. Your credential isn't the problem and no edit to the browser request resolves it, so send the request from your own back end.